Did an agent alter a memory store, and which skills did it have attached? For a Claude Managed Agents (beta) session, a Developer or Admin can check both in the Inspector side panel of the Claude Console session viewer. The same place reveals the container path of each mounted file, repository, and memory store, the memories inside each store, and any files the agent wrote to `/mnt/session/outputs`. All of this is on the Resources tab.